customize is an item in the Litigation Legal plugin for Claude that offers guided customization of the user's litigation practice profile. Its purpose is to let the user change one thing without re-running the whole cold-start interview, the plugin's interview that branches by role and side. Adjustable settings include practice role and side (plaintiff / defense / mixed).